Midway through pre-launch checks on a car-rental fleet agent, a test that should have been refused went through. The administrator tightened a rule, and the developer plans to retry straight away in the session that is still open.

Workload authorization grants, in beta on self-hosted Claude Managed Agents, give each agent an OAuth token for a protected MCP server, and they set a stricter routine after a failed test. The developer fixes the cause and then waits 5 minutes. After the wait, every test is run again in order, including those that passed before: the tool call with the vault, the call with no vault, the unknown agent, the forbidden scope and the log check. Each run uses a new session, so the open one is not reused. Agents should rely on the grant only after this full repeat succeeds.